An operator who prefers clicking to sending an HTTP request can pause an agent from the console of a self-hosted Claude Managed Agents server under two conditions: that console shows risk detection, and the agent isn't already archived or paused. The path begins at **Agents**. After opening the agent and verifying the ID shown in the URL, the operator chooses **Pause agent** and confirms the action.